A TRES user may want a contact called "Burn Address", or a similar label, for the zero address `0x0000000000000000000000000000000000000000`. For that reason the address stays in the export whenever it shows up among the unidentified counterparties. Keeping it is one of the edge-case rules of tres-export-3rd-party-contacts, a skill in the TRES Finance plugin for Claude Code that writes such addresses to an XLSX workbook.